**Desktop sign-in controls in the Enterprise Admin Console**

**Desktop sign-in**, under **Organization settings > Desktop 3P > Connection** in the Enterprise Admin Console, holds the controls for unblocking other accounts in Claude Desktop. The block keeps personal accounts and other organizations' accounts out of the app. An administrator can allow one more organization or remove the block, on every device or on one device. The **Block other accounts after a member signs in** switch and the **Allowed organizations** row appear there only if the organization has ever turned on the switch or already has a saved list.